**Some of our files are huge. Is there a setting to cap how much Claude sees when it opens one with the text editor tool, and will it work on any version of the tool?**

There is a setting, but it depends on the version. The Claude API's text editor tool accepts an optional `max_characters` parameter in its definition, which controls truncation when large files are viewed. It is compatible only with `text_editor_20250728` and later versions, so a definition using an earlier type needs updating first. This entry in the Messages API `tools` array sets a 10,000-character limit:

```json
{
  "type": "text_editor_20250728",
  "name": "str_replace_based_edit_tool",
  "max_characters": 10000
}
```

The tool is client-side, so your `view` handler applies the cut.